Why would a files-only AI security server need to answer prompts? In Inference hooks for Claude Enterprise, two mechanisms contact the server with a prompt alone, even when its job is limited to the beta file checks. One is **Test connection**, which sends a test prompt. The other is the recovery check made once the circuit breaker has tripped. A server that ignores the recovery prompt keeps the breaker tripped, and it stays that way until **Enforce verdicts** is turned on again.